**`browser-intake-us5-datadoghq.com` in Claude Code**

`browser-intake-us5-datadoghq.com` is the Datadog intake host that receives operational error reports from the Claude Code CLI. Two conditions must both hold before anything is sent there: the CLI uses the Anthropic API directly, and a server-side rollout gate has enabled the reports. Claude Code treats this host as optional, so an administrator building a proxy or firewall allowlist can leave it out. Setting either the `DISABLE_ERROR_REPORTING` or the `DISABLE_TELEMETRY` environment variable turns the error reports off.